A scheduled log from the Claude Cookbook's repository reviewer, a Python agent on the Claude Agent SDK, has three parts per run. First comes a summary with session, subtype, turns, denials, a four-decimal `cost_usd=` (`n/a` if `total_cost_usd` is `None`) and each attempted tool listed once. Second is the `VERDICT:` line. Third are the findings, where any entry lacking a string `id`, `file` or `summary` is skipped. The recipe's `report()` function produces these lines, using its helpers `sequence_of` (returns list items or nothing) and `clip` (caps length).

```python
print(f"VERDICT: {verdict}")
for finding in sequence_of(outcome.payload.get("findings")):
    match finding:
        case {"id": str(finding_id), "file": str(file_path), "summary": str(summary)}:
            print(f" {clip(finding_id)} {clip(file_path)}: {clip(summary)}")
```